**Settings levels that carry no identifier**

Not every settings level reported by the Anthropic Terraform provider comes with an identifier. In the `sources` schema of `anthropic_beta_claude_tag_slack_workspace`, which shows the level a setting comes from, channel levels carry identifiers like `slack_channel_id` and the workspace level carries `slack_workspace_id`. Two level names list no nested attributes. One is `slack_default`, empty under `enabled`, `environment_id` and `guest_policy`. The other is `default`, empty under `environment_id` and `guest_policy`. Compare a level with an identifier and one without:

```text
sources.environment_id.slack_workspace.slack_workspace_id
sources.environment_id.slack_default
```